An attestation event can be lost at either of two points in a pipeline that already reads the unfiltered Compliance API Activity Feed. It can be fetched and then discarded by code that does not know its `type` or one of its field values. It can also go unfetched because it became queryable after the pipeline had moved past its `created_at`. Passing unknown values through fixes the first; 4-hour and daily 15-day re-reads address the second. For Security posture activities, these two checks are called unrecognized values and late activities.